**The 60% low-confidence warning**

Below 60% is the threshold at which a payer reviewer should be warned that clinical data extracted from a prior authorization request carries low confidence. The number compared against it is a simple average: the confidence scores for the extracted items are averaged into one overall figure. This rule sits in Step 3, the clinical data extraction step, of the Intake & Assessment subskill in Anthropic's Prior Authorization Review skill, a Claude Code skill in the anthropics/healthcare repository.